**Q: I assume the table-size query in `/explore-data` also reads from `information_schema`, like its table-listing query does. Correct?**

No. In the `/explore-data` skill of Anthropic's Data Analyst plugin, the PostgreSQL queries for listing tables and column details use `information_schema`, but the table-size query reads from `pg_catalog.pg_statio_user_tables`:

```sql
SELECT relname, pg_size_pretty(pg_total_relation_size(relid))
FROM pg_catalog.pg_statio_user_tables
ORDER BY pg_total_relation_size(relid) DESC;
```

It selects `relname` along with `pg_total_relation_size(relid)` wrapped in `pg_size_pretty`. Sorting uses `pg_total_relation_size(relid)` with `DESC`, so the tables appear from largest to smallest. The skill offers this as one of its schema discovery patterns for when a data warehouse is connected, and it marks the query as PostgreSQL.